Why would a working bookmark be rejected as a setting? A developer at a hotel-housekeeping app asked that after reusing a saved link, `https://ops.example.com:8443/team/agents`, to tell his self-hosted Claude Managed Agents server where its console lives. He wanted risk detection emails, the alerts about flagged high-risk sessions, to link back to it. The server log contained:

```text
console.url carries a path
```

On a self-hosted Managed Agents server, `console.url` holds three parts at most: the scheme, the host, and the port. Everything after the port in his bookmark, `/team/agents`, is a path and has to go. The corrected value is `https://ops.example.com:8443`, which also meets the rule that the scheme be `https`. He saves the setting and restarts the server. The server log is where this error appears; the `check-mail` command covers the mail errors.